So that an email address does not go out as a client's identity, Claude Code blocks certain calls without prompting. A call is blocked if it is a shell, file, web fetch or MCP call and it carries git's address or the signed-in account's address next to a word declaring who is calling. A plugin in the `user` tier is likewise refused when it makes its own `$.session.identity()` call. Both refusals are the work of the built-in mod named `privacy`.